A developer about to build an agent product is deciding whether to write the foundation from scratch, and he looks for what a shipping automation company began with. Agemo, which makes the chat-based automation platform CodeWords, named the Claude Agent SDK as its base. Co-founder Osman Ramadan said in Anthropic's case study: "We're using the Claude Agent SDK as our starting point and are in active discussions with Anthropic's API team about how we can contribute our work back to benefit the broader developer community." At the time of that statement, the contribution was under discussion with Anthropic's API team; Ramadan described talks in progress, not work that had already been released.